Aisha, a freelance developer, is writing her first Claude Code slash command and cannot see how the words a user types after the command name reach the instructions in her Markdown file.

The example-plugin in anthropics/claude-plugins-official handles it with the `$ARGUMENTS` placeholder. In `commands/example-command.md`, the body of the command contains this line:

```
The user invoked this command with: $ARGUMENTS
```

The placeholder refers to the arguments the user supplied when invoking the command. The file shows two sample invocations:

```
/example-command my-argument
/example-command arg1 arg2
```

In the first, the arguments are `my-argument`; in the second, they are `arg1 arg2`. Aisha puts `$ARGUMENTS` in her own command's Markdown body wherever her instructions need to mention the user's input.